Marek changed a few lines in an existing file of Anthropic's Terraform provider and wrote a new paragraph of documentation. Neither is a new feature, so he is unsure whether such small edits come under the terms that contributors sign.

The definition in the Anthropic Terraform project's Individual Contributor License Agreement (CLA) v2.2 sets no requirement that the work be a new feature. A "Contribution" is any original work of authorship, including any modifications or additions to an existing work. It must be intentionally submitted to Anthropic, PBC, either for inclusion in or for documentation of any of the products that the company owns or manages. The agreement calls those products the "Work." Marek's edits modify an existing work and his paragraph documents a product, so both count once he intentionally submits them, provided they are original authorship.